Before deleting data or changing a shared or production system, Claude may ask you in the conversation whether to go ahead, even in a Claude Code session where it otherwise skips routine questions. That check-in comes from the instructions of the Proactive output style. It shouldn't be confused with a permission prompt: the two are separate, and the conversational check is only an instruction Claude follows.